**Q: Weird one: since I migrated to `computer_toolset_20260801`, Claude seems to expect several key presses but my machine registers one. What am I missing?**

Most likely the `repeat` field. In this version of Claude's computer use tool, the `key` member tool takes an optional `repeat` count, anywhere from 1 to 100. A handler that quietly skips fields it doesn't recognize presses the key a single time, whatever Claude asked for.

Read the count from the block's `input` and loop. A Python sketch:

```python
def handle_key(params):
    for _ in range(params.get("repeat", 1)):
        press_requested_key(params)
```

`press_requested_key` is a placeholder for your existing key-press code. Supporting `repeat` is one of the required changes when upgrading from `computer_20251124` or `computer_20250124`.